**Q: What does my system need to validate on a Claude Tag identity token?**

Whichever system accepts a Federated agent access token checks five things:

- **Signature**, against the public keys that Anthropic publishes, and **issuer**. Together they prove that Anthropic issued the token.
- **Audience**, which proves the token was issued for the destination it's presented to: your gateway, your authorization server, your Google Cloud provider, or AWS.
- **Expiry**, which proves the token is fresh.
- **Subject**, which names your organization.

The subject check can't be dropped. Every Claude Tag organization's tokens come from the same issuer, and the first four checks can pass for a token that belongs to someone else.